History code written before server-side summarization was enabled often keeps only the reply string, and that habit breaks a requirement of the Claude API's beta compaction feature, which runs on Opus 4.6+, Sonnet 4.6+ and Fable / Mythos 5/5.1/5.2. In the Python SDK the difference is one value:

```python
# Wrong with compaction: text only
messages.append({"role": "assistant", "content": assistant_message})

# Right: every content block is preserved
messages.append({"role": "assistant", "content": response.content})
```

Here `assistant_message` is the reply's text. The second line matters because the summary of earlier turns arrives as a `compaction` block that has to be passed back on later requests.